**Anthropic Java SDK 2.21.0 and 2.24.0: a preview model and Vertex locations**

Version 2.21.0 of the Anthropic Java SDK, released on 2026-04-07, added support for the model claude-mythos-preview. It also added support for the US multi-region endpoint on Vertex. The Vertex EU region was not part of that release: it was added in version 2.24.0, dated 2026-04-09.